Knowing what to trust before clicking is the purpose given for one entry in the Claude marketplace on claude.com. That entry says it places real-time scam detection directly inside Claude, and it sums itself up as "Instant scam protection for messages, links, and more." The entry is McAfee.